**Reviewing a stacked branch against its parent in Claude Code**

When a branch is stacked on another with Graphite or git-town, a Claude Code bug review can use the parent branch as its point of comparison in place of the default branch on `origin`. Three conditions must hold: you are on Claude Code v2.1.347 or later, Claude Code detects the stack, and you typed no review target. The command that behaves this way is `/code-review`, entered on its own at the prompt.